**Fitting a widget to its host's theme, size and display mode**

An MCP app widget, drawn inside an iframe in the chat, can find out about its surroundings and can ask to be shown differently. To request `fullscreen`, `pip` or `inline` display, it sends the host a call to `app.requestDisplayMode({mode})`. To read the theme, the host's CSS variables, `containerDimensions`, `deviceCapabilities` and the `displayMode`, it relies on `app.getHostContext()` and the `app.onhostcontextchanged` handler. All three belong to the `App` class of `@modelcontextprotocol/ext-apps` and are documented in the `build-mcp-app` skill of the `mcp-server-dev` plugin.